**Decision guide: does a question fall within AdisInsight's stated scope?**

Someone browsing the Claude marketplace for a plugin on drug development may come across AdisInsight, an MCP (Model Context Protocol) server by Springer Nature. An MCP server connects an AI application to outside data or tools. The simplest way to judge whether this one is relevant is to compare the work at hand with the three areas of intelligence that its listing names.

1. Is the work about the drug development pipeline? Pipeline intelligence is the first area that the AdisInsight listing names.
2. Does the work concern clinical trials? The listing names trials as the second area that Springer Nature's server addresses.
3. Does the work involve deals? Deals intelligence completes the list of three.

When the answer to any of these questions is yes, the subject matches what AdisInsight is described as providing. When all three answers are no, the subject lies outside the areas that the description mentions.

A person who decides that the plugin fits can go to its marketplace page, https://claude.com/marketplace/plugins/adisinsight, and use the "Add to Claude" link, which opens in a new tab. The entry to look for carries the name AdisInsight and credits Springer Nature as the provider of the MCP server.